Observing logs from an amateur astronomy society are free text, and a developer wants to compare how different Claude Opus versions fill in target, telescope and seeing. The comparison script needs a list of Opus IDs that accept a schema.

Structured outputs, which make Claude's response follow a JSON schema sent with the request, work with seven Opus models. With the Anthropic Python SDK, the script can loop over them:

```python
opus_models = [
    "claude-opus-5-6",
    "claude-opus-5-5",
    "claude-opus-5",
    "claude-opus-4-8",
    "claude-opus-4-7",
    "claude-opus-4-6",
    "claude-opus-4-5-20251101",
]

for model_id in opus_models:
    response = client.messages.parse(
        model=model_id,
        max_tokens=4096,
        output_format=Observation,
        messages=[{"role": "user", "content": f"Extract observation data from: {log}"}],
    )
    print(model_id, response.parsed_output)
```

`client` is `anthropic.Anthropic()`, `Observation` is the developer's Pydantic model, and `log` is one night's entry. Three IDs are from the 5 line and four from the 4 line, and only the Opus 4.5 ID ends in a date.